Claude Cowork is well suited, in Anthropic's description, to multi-app, multi-step overhead. Anthropic's guide "Claude for the legal industry" says businesses use Claude beyond pure legal work for the day-to-day knowledge work that fills the rest of the workweek, such as triaging email, prepping for meetings, drafting status updates and other administrative work. Its example is that the same tool that redlines an NDA (non-disclosure agreement) in the morning can clear an inbox and prep tomorrow's deposition in the afternoon.